**Q: I'm browsing Anthropic's financial-services repo on GitHub and found something called "DCF Model Builder". What does it actually produce?**

That is the `dcf-model` skill in the model-builder agent plugin of the `anthropics/financial-services` repository. It builds Discounted Cash Flow (DCF) models for equity valuation, following investment banking standards. The skill retrieves financial data from SEC filings and analyst reports, projects cash flows, calculates WACC (weighted average cost of capital, the discount rate), and runs sensitivity analysis. The deliverable is a detailed Excel model with an executive summary, and the sensitivity analysis sits at the bottom of the DCF sheet. The repository's README says its agents draft analyst work product for review by a qualified professional, and that nothing in it is investment advice.